`EagerInputStreaming` is set through a `BetaToolParam` when a tool belongs to the Anthropic Go SDK's beta tool runner, the helper that runs Claude's tool calls. Besides passing the tool to the runner in its `[]anthropic.BetaTool`, add a `BetaToolParam` to `params.Tools`, where `params` is the `BetaMessageNewParams` for the request. That entry carries the `EagerInputStreaming` field along with the values of the tool's `Name()`, `Description()` and `InputSchema()`.